**Continue with Claude** appears in a dialog box that is off for a connector listing until Anthropic enables it. The dialog box lets new users sign up for your application with Claude while adding your connector, a beta service on Claude Platform. Two actions on your side lead to it being shown: test it with your listing, and ask Anthropic to turn it on.